**Working through Anthropic's agent-sdk-workshop. Is there a special schema language for describing the JSON I want back?**

There isn't one to learn. In the agent-sdk-workshop, the schema for structured output from a Python Claude Agent SDK agent is a standard Python dataclass or a TypedDict. Structured output means the model returns JSON validated against that schema in place of free text. A small dataclass schema looks like this:

```python
from dataclasses import dataclass, field

@dataclass
class AccountBriefing:
    account_id: str
    health: str
    risk_signals: list[str] = field(default_factory=list)
```

Each attribute names a field of the JSON. The schema then goes to `ClaudeAgentOptions`, under a parameter whose exact name may vary by SDK version, so check the Python SDK reference for it.